Devon writes code for a medical billing firm and spends his day in VS Code. After the firm's health-data setting for Claude was applied, his editor add-on behaved as before, so he concluded it must be covered by the firm's agreement with Anthropic.

That conclusion is wrong. The Claude Code extensions for VS Code and JetBrains keep working with the HIPAA configuration applied to a Claude Enterprise organization, but the organization's Business Associate Agreement (BAA) doesn't cover them. They aren't part of Claude Code (local mode), which means a local session in the terminal or in the Code tab of Claude Desktop. For work that must fall under (local mode), Devon should use one of those two places, signed in with his Claude Enterprise account and connecting directly to the Claude API.